Dropping the rest of a row after a pass is a purely cost-based step in the model × effort walk, which searches Claude model tiers (rows) and effort levels (columns) for the cheapest setting that meets an eval's quality floor. Each cell to the right of the pass uses higher effort and costs more, so none can beat the passing cell, now the incumbent, whether or not it would clear the floor. No assumption about quality is required, which keeps the rule valid even when quality is non-monotonic in effort.